The organizer of a community garden, who codes a little, has an idea for a plot-booking app and would rather have an agent build that than the bundled sample. The CLAUDE.md in Anthropic's archived riv2025-long-horizon-coding-agent-demo repository describes how Claude Code should help create a new project by drafting a build plan interactively.

Claude Code is to ask what the app does and who it is for, which tech stack the user prefers, and what the key features, pages and data models are. It then reads `prompts/BUILD_PLAN_TEMPLATE.md` for the skeleton structure and generates `prompts/{name}/BUILD_PLAN.md`, filling every section from the user's answers. The plan is shown to the user and revised until the user approves it. Two further files are optional: `prompts/{name}/EXAMPLE_TEST.txt` and `prompts/{name}/DEBUGGING_GUIDE.md`.